Forty turns into entering race results, a running club's agent stops with a 400 error. The only recent change is a line that deletes the earliest captures from the conversation.

The agent uses Claude's computer use tool on a model with preserved thinking. On such models, taking a screenshot out of the history invalidates every thinking block that follows it and is already in the history. When those blocks are sent again, the Claude API can answer with a 400 error.

The recommended alternative is on-demand compaction, which is in beta. If the developer cannot use it, the fallback has two parts: prune several screenshots at a time, and drop the thinking blocks that became invalid. This has a cost. A model with preserved thinking carries on without the dropped reasoning, which can mean more output tokens.